**Q: I'm trying to get my own product team to share what they learn about AI tools. How did knowledge about Claude Cowork travel among HubSpot's PMs?**

Kolin Koehl, Sr. Director of Product Management and GM of Service Hub at HubSpot, pointed to a Slack channel. HubSpot has a channel where product managers (PMs) share their AI experiments. After Claude Cowork was rolled out, Koehl said, PMs filled that channel with demos of how they set up their "Cowork brain" and which workflows they were executing. Koehl described the learning as "contagious." Speaking in Anthropic's Q&A with HubSpot leaders, Koehl also said that Cowork is not just a tool for PMs but "a new way to get product work done."